A browser-testing agent clicks through checkout flows on Claude Sonnet 5.5 with thinking type `"between_tools"`. Its maintainer captured real sessions and tried to replay them with one addition, to see whether trimming old page snapshots costs the model its earlier reasoning. Every replay was rejected.

The addition was `block_binding`, the beta control for preserved thinking, which verifies that replayed `thinking` blocks match the system prompt, tools and messages before them. On Claude Sonnet 5.5, `"between_tools"` rejects `block_binding`. The replay has to change the type to `adaptive` and carry the header `anthropic-beta: thinking-binding-controls-2026-08-01`:

```json
"thinking": {"type": "adaptive", "block_binding": {"prefix_mismatch_behavior": "drop_block"}}
```

The result still describes the captured traffic. Thinking configuration lies outside the prefix that the Claude API compares, so this rewrite does not change the verdict. The preserved-thinking migration probe, a script that replays captures for this measurement, makes the same substitution and prints it.